# Help desk notes: member reports in the unified Claude experience

Three tickets from a Claude Enterprise organization running Chat and Cowork unified, the experience where a chat moves into a cloud sandbox when it needs to run code or work with files.

**Ticket 1: "I can share most chats, but not this one."**
Ask whether Claude ran code or worked with files in the conversation. After a conversation has used its sandbox, two settings in Organization settings govern sharing: *Share chats* and *Share cloud sessions*. The more restrictive one applies, so the conversation can be shared only if both are on.

**Ticket 2: "I can't let Claude approve actions for me."**
Check *Allow "Automatically approve" mode* in Organization settings. While it is off, users can't hand approval over to Claude and must approve each action themselves. That covers tool use, file edits and website browsing.

**Ticket 3: "Computer use doesn't work for me in Claude Desktop."**
Computer use (beta) lets Claude use a user's computer through Claude Desktop. Work through these checks:

1. The feature is reaching organizations gradually, so confirm that yours has it.
2. It is off by default. An admin finds it in Organization settings > Capabilities.
3. For a grant by role, look in Organization settings > Roles > Capabilities and confirm that computer use is on for the member's role.
4. Confirm that the member also has Chat and Cowork unified. Computer use granted by role depends on it, though it may come from a different role than the one granting computer use.